**Adding a git-based plugin to a marketplace served over HTTPS**

An administrator of Claude Desktop on 3P who serves `marketplace.json` over HTTPS can still list a plugin kept in a git repository. The clone is made with no credential, and the perimeter firewall has to permit that repository's host. Git must be on the device if the app is older than 20.12914.0. Without a full commit SHA in `sha`, the plugin won't install automatically. The repository is specified in the plugin's `source`.